# Decision guide: which Claude Cowork feature fits the marketing task?

**You need a brief for a campaign.** Run `/campaign-plan`, a skill in the Marketing plugin for Claude Cowork. It produces a complete brief that sets out objectives, audience, messaging, channel strategy, content calendar, and success metrics.

**You want broad marketing help in one package.** Add the Marketing plugin itself. Its scope includes content creation, campaign planning, performance analysis across channels, brand voice consistency, competitor tracking, and reporting on what's working.

**Your admin manages plugins and Marketing isn't offered yet.** For an ad performance recap, skip the plugin step. A prompt that asks Cowork to analyze the campaign and build the recap deck works without it.

**You care about the structure and voice of the draft.** Drop an example you like into the working folder, which is the folder on your machine that Cowork reads from and writes to. Cowork matches the example's structure and voice.

**You are unsure which angle to take.** Add "draft three versions with different angles" to your prompt, then pick the version that works best.

**You will report on the same campaign every week.** Create a Cowork project from the working folder. The project keeps the data sources, instructions, and scheduled runs attached.

**A plugin skill is close, but doesn't follow your practices.** Treat it as a starting point and customize it with your own expertise, or save the work you just finished as a skill of your own. For the plugin's reporting skill, one prompt offers both routes:

```
Make what we've done in this task so far into a skill, or edit the /performance-report skill with my feedback.
```